Claude Sonnet 4 is a retired Claude model whose one exception is Claude Models on Google Cloud (Google managed). Claude Sonnet 4.5 is retired too, and its exception is a different platform: Amazon Bedrock, on bedrock-runtime. Their specifications are otherwise alike, with a context window of 200K tokens, max output of 64K tokens, and base prices of $3 per million input tokens and $15 per million output tokens.